**Q: One of my plugin's MCP servers seems to vanish at load with no error. Can Claude Code catch that kind of thing ahead of time?**

Run `claude plugin validate`. Claude Code 2.1.281 added MCP server checks to that command, and they report three kinds of problems:

- `.mcp.json` entries that would be silently dropped at load
- `${user_config.*}` references that have not been declared
- insecure URLs

The first check matches your symptom: an entry in the plugin's `.mcp.json` file that Claude Code would drop without a message is reported during validation. The same run also shows undeclared `${user_config.*}` references and insecure URLs.